**Chat log: identifying a Claude Enterprise MCP tunnel during an on-call shift**

**Priya:** The ticket asks which release our MCP tunnel is on. I was going to run `helm list -n mcp-tunnel`.

**Tomás:** That shows the chart version for an install made with `helm`. This one runs on Docker Compose, so go to the deployment directory and open `.env`. The image digests in that file identify the release.

**Priya:** I see two of them:

```
sha256:c146ff0fe686494319ef97252d598165e0ae04f75ab0be15b1639bb4db176593
sha256:c2c8d7e0b49f5cd892d76e9912d87a7c543d929425637d7d2fa7a57d1444f94b
```

They both begin with a `c`. Which is which?

**Tomás:** The first, starting `c146ff`, belonged to `tunnel-gateway` `v1.0.0`, the proxy image in release 3.0.0. The second, starting `c2c8d7`, was the digest of `tunnel-client` `v0.4.9`, the tunnel client image in that same release. Anthropic published 3.0.0 on December 15, 2026.

**Priya:** Should there be a third image for setup? The ticket form has a field for it.

**Tomás:** Put `tunnel-gateway` `v1.0.0` in that field. In 3.0.0 the setup component ran from the proxy image, so one name, version and digest covered both roles.

**Priya:** Then my answer is release 3.0.0, identified by matching both digests from `.env`.

**Tomás:** Yes. Paste the full digests into the ticket so the next person can compare every character. If you get the same question about the Kubernetes cluster, which was installed with `helm`, your original command is the one to use.